**How the contract-review skill looks for contracts in Gmail**

Anthropic's Small Business plugin, kept in the GitHub repository anthropics/knowledge-work-plugins, gives Claude 44 skills spanning finance, sales, marketing, operations and hiring. One of them is contract-review. Among its files is a reference document, gmail-fetch.md, which covers a single job: locating contract attachments in recent email. The file directs Claude to do this through the Gmail MCP connector, which links Claude to the user's Gmail and supplies the tools for searching and fetching mail.

The search uses the connector's `search_threads` tool, with a query aimed at recent emails that carry attachments:

```
Query: "has:attachment (contract OR agreement OR NDA OR MSA OR SOW) newer_than:14d"
```

The query has three parts. The term `has:attachment` asks for mail with an attached file. The group in parentheses lists five alternative keywords: contract, agreement, NDA (non-disclosure agreement), MSA (master services agreement) and SOW (statement of work). The term `newer_than:14d` limits the search to the last 14 days.

Two prohibitions in gmail-fetch.md bound what Claude is to do with mailbox access. The first concerns reading. Claude is told not to read emails unrelated to the contract, and the file glosses this as "no general inbox trawl". The second concerns writing. During the review workflow, Claude is told not to send any reply and not to draft any email. Under these rules, the skill's use of Gmail consists of finding the contract and reading it.